**Q: My notes on the Model Context Protocol stop at the 2025-11-25 spec. Has anything come out since then, and did I miss any revisions in between?**

One revision came directly after it. The Model Context Protocol (MCP) specification revision 2026-07-28 followed 2025-11-25, so 2025-11-25 is its immediate predecessor and no revision sits between the two. The changes for 2026-07-28 are described relative to 2025-11-25, which makes your notes the right baseline for comparison. Expect substantial differences. Among other things, 2026-07-28 removed the `initialize` handshake and protocol-level sessions, added the `server/discover` RPC, and introduced `subscriptions/listen` for change notifications sent from server to client.